A developer building a recipe-planning app uses the same Claude request code in two deployments, one per cloud, and is puzzled that a capability works in one and is missing from the other. Claude Platform feature availability varies by provider platform. Five platforms are tracked separately: the first-party Claude API, Claude Platform on AWS, Amazon Bedrock, Google Cloud Vertex AI and Microsoft Foundry.

On each platform a feature has one of four statuses: GA (generally available), beta, not supported, or unconfirmed, meaning not verified either way. Message threads show the spread: they are beta on the first-party Claude API, Claude Platform on AWS and Foundry, and not supported on Bedrock or Vertex AI. The developer should look up the status for each pairing of feature and platform, since support on one platform does not settle support on another.